A materials manager expects to be asked, months from now, who picked the stamping vendor and what they were looking at. The selection record written under the supplier-quote-request skill of Claude for Manufacturing covers who decided, when, which bids were on screen and which suppliers had not responded. The full record is saved, and it is also shown in the reply as a short summary table that uses the field names `decided_by` and `decided_at`. Normally `decided_at` is the current time with its zone. There is one exception: when the buyer has given a date that the session clock disagrees with, the skill tells Claude to use the buyer's date and say that the time of day is not known. The manager can check both fields in the reply when the decision is recorded.